**Nine checks pass and one fails: answering Claude Managed Agents**

Imagine a workload authorization grant, the JWT Anthropic posts on behalf of an agent in Claude Managed Agents (beta, available by request), that has a trusted issuer and a valid signature but comes with a request for a scope the caller isn't allowed. A bearer token, with its audience limited to the request's `resource`, goes out only if all checks succeed, so this request gets none. The authorization server replies with a standard OAuth error instead, of the kind named `invalid_scope` or `invalid_grant`.